**Briefing for Organization Admins: Availability, Defaults, and Sharing in Claude Artifacts**

Claude Artifacts are the designs, animations, decks, documents, dashboards, and small interactive tools that Claude makes for a user. An admin has three matters to track.

**Plan availability.** Every Claude plan, the Free plan among them, includes Claude Design, Claude Slides, and Claude Docs. The other two tools are in beta: Claude Dashboards on paid plans, and Claude Motion on Team and Enterprise plans.

**Default state.** On October 15, 2026, Claude Design, Claude Slides, and Claude Docs turn on by default. HIPAA-enabled organizations are the exception to that change. Claude Dashboards and Claude Motion remain off until an admin enables them. Each of the five tools is managed in Organization settings > Artifacts.

**Who can see an artifact.** Nobody but the creator sees an artifact until the creator shares it. A shared link is private by default, and it lets a team work with Claude on the same doc, deck, design, or dashboard. How far a link can travel depends on the plan:

- On Team and Enterprise plans, links stay inside the organization unless External sharing is turned on. An Owner or Primary Owner makes that change in Organization settings > Artifacts.
- On Free, Pro, and Max plans, a user can share with anyone who has the link.

The tool controls and the External sharing setting sit in the same settings location, but Anthropic names different roles for them. Admins manage the individual tools, while External sharing is assigned to an Owner or Primary Owner.